# Lecture notes: sending messages and managing the organization are separate jobs

Claude Platform divides work between APIs. The Messages API is where an application talks to Claude. The Admin API, rooted at `https://api.anthropic.com/v1/organizations/*`, manages the organization itself and sends no messages.

**What counts as management.** The Admin API handles:

- people: members, their roles and invites
- structure: workspaces and workspace members
- access: API keys, service accounts and workload identity federation (WIF)
- reporting: rate limit reports, and usage and cost reports
- encryption: customer-managed encryption keys (CMEK)

User profiles for end customers sound like membership data, but they belong to a separate API.

**The division extends to credentials.** An organization admin creates an Admin API key (`sk-ant-admin...`) in the Claude Console, and that key covers most Admin API endpoints. It fails on the Messages API. The same limit applies to an OAuth token whose only scope is `org:admin`: it can administer the organization but can't be used to send a message. A program that invites a member and then asks Claude to draft a welcome note can't do both steps with either of these two credentials alone.

**Where the code lives.** Every Anthropic SDK, in any language, exposes the Admin API as `client.beta.organization` in releases from August 26, 2026 on. The `ant` CLI groups it under `ant beta:organization`.

**One accessor, two APIs.** The `.analytics` accessor under `client.beta.organization` is shared. The Usage and Cost Analytics API occupies `.analytics.usage` and `.analytics.cost`, and both Console and Claude Enterprise organizations can call it. The Claude Enterprise Analytics API uses the same accessor but is a separate API for Claude Enterprise organizations.